**`self_hosted`: how a switch is carried out**

Creating a `self_hosted` environment is the central step in switching Claude Managed Agents (beta) from a cloud environment to a self-hosted sandbox, where tools and code run on your own infrastructure. The existing agent stays as it is, because the model, prompt, and tools are set on the agent and not on the environment. After creating the environment, reference its ID in new sessions and deployments.